"Hybrid" is the approach that the `Workflow` tool description suggests as a useful default in Anthropic's orchestration mode example for the Claude API, written in Python for `claude-opus-5-6`. `Workflow` is a custom tool that runs independent subtasks as parallel agents. The hybrid approach has two steps: the main agent first scouts inline, in its own loop, to discover the work-list, and then it fans subagents out over that list. The description words it this way: "A useful default is hybrid: scout inline first to discover the work-list, then fan out over it."